Consider a handler woken by a webhook, or a process that never stops polling: either one settles how a self-hosted Claude Managed Agents (beta) worker claims work. Where the sessions run is a separate question, answered by in process or sandbox per session. Making both choices gives you your deployment pattern. Check the result against your worker, because the `ant` CLI and the SDK workers (Python, TypeScript, Go) support different combinations, and webhook triggering is missing from the CLI.